**Changing your mind about sharing data to improve Claude**

A Claude Pro subscriber who once allowed Anthropic to use their data for improving Claude may later prefer not to, and a Claude Free or Max user who declined may later want to allow it. Either change is possible at any time on these Claude.ai consumer products, by updating the account's privacy settings. Two limits apply after opting out: training that has begun or finished keeps the data, and safety-flagged conversations can still serve Anthropic's trust and safety work.